**I assume Zomato in Claude only handles browsing, and payment and delivery tracking happen somewhere else. Correct?**

No, the Claude marketplace listing for Zomato describes more than browsing. It says that the Zomato MCP server, which links Zomato's food ordering service to Claude, lets users place orders, track deliveries in real time and pay securely with QR codes, "all in one conversation." QR codes are the payment method that the listing names. It sums up the scope this way: "From craving to doorstep, every step of the ordering journey is collapsed into a single AI-powered workflow." By the listing's account, ordering, payment and tracking all belong to the same conversation with Claude.